A timestamp like `2026-07-01T00:00:00Z`, in RFC 3339 form with its required UTC offset, is the kind of value that narrows a listing of on-machine Claude Enterprise sessions. It goes into `created_at.gte`, `created_at.gt`, `created_at.lt`, or `created_at.lte`. Narrowing by user or organization is not offered, in contrast to the remote list, so metadata (never transcript content) arrives for all linked organizations the key can read. The endpoint is the Compliance API local session list, `GET /v1/compliance/apps/sessions/local`.